A newly hired controller is setting up the TRES Finance plugin in Claude Code and starts hunting through his account for a key to paste in somewhere. He can stop looking, because no API token is required. The plugin bundles the TRES Finance MCP connector, its link to TRES data, and on first enable a browser window opens where he logs in to his TRES Finance account. Authentication is handled automatically via OAuth.

The terms for what passes through that connection come from TRES Finance. Data exchanged with the bundled connector is handled under the TRES Finance privacy policy, published at https://tres.finance/privacy-policy/.